Which Claude platform has the legacy usage report at `GET /v1/organizations/usage_report/messages` but no legacy cost report to go with it? The same one that rejects Admin API keys, leaves out most Admin API endpoints, and sends administrators to the Claude Console to manage workspaces. Cost data there comes from the usage and cost analytics endpoints, which are in beta. The platform is Claude Models on Google Cloud (Anthropic managed).